Seeing where a support conversation might branch on a user's request, and sensing how Claude should sound along the way, are separate planning needs for a Claude chatbot. For the branches, some of Anthropic's customers find it helpful to draw an interaction flowchart. For tone, reply length and depth of detail, Anthropic's customer support agent guide suggests that it might be useful to write out the actual words of the ideal chat interaction.